`/rooms/content/digital_signage/contents` is the Zoom Rooms Content API path for digital signage content items. Per the Rooms reference in the Zoom plugin for Claude (anthropics/knowledge-work-plugins), `GET` on it lists the items, and `POST` on it adds a digital signage URL through the operation `AddadigitalsignageURL`. A single item, addressed by `{contentId}`, supports `GET` to fetch it, `PATCH` to update its attributes and `DELETE` to remove it.

```
GET, POST            /rooms/content/digital_signage/contents
GET, PATCH, DELETE   /rooms/content/digital_signage/contents/{contentId}
```